**Keys that outlive the session token**

Sam's storage gateway hands every caller a key that lasts a week. Now Claude Code sessions trade their tokens for these keys too, so a short-lived credential turns into seven days of access.

In a Claude Code self-hosted environment (public beta on Team and Enterprise plans), the session token in `CLAUDE_CODE_SESSION_ACCESS_TOKEN` carries an `exp` claim, a Unix timestamp. Its default lifetime is four hours, with a maximum of eight. Any credential that a service derives from the token should be bounded to that `exp`, or shorter. Tight limits matter because verification is offline and Anthropic publishes no revocation feed for session tokens.

Sam picks one hour for his keys and caps that at the token's expiry. In Python with PyJWT, where `payload` is the verified result of `jwt.decode`:

```python
import time

key_expiry = min(payload["exp"], int(time.time()) + 3600)
```